**Can I run one Claude Code background task on Opus and another on Sonnet, or do they all share one model?**

Each background session can run on a different model. In agent view, the research-preview screen opened by `claude agents`, change the model in the dispatch input between tasks. Enter these lines one at a time:

```text
/model opus
refactor auth
/model sonnet
run the test suite
```

The refactoring session starts on Opus and the test-suite session starts on Sonnet, because a `/model` choice applies to the sessions dispatched after it. It stays with that agent view window and isn't saved to a settings file.

When you start a session from the shell, pass `--model` with `claude --bg` to override the model for that one session.